A DevOps engineer at an energy analytics company uses Claude Platform on AWS in workspaces that keep no prompts. Asked to make a Mythos-class model available, he assumes that the switch and the stored data both sit with Amazon, because "AWS" is in the product name.

On Claude Platform on AWS, retention works the same way as on the direct Claude API. Covered models (Mythos-class models and similarly capable future models that Anthropic designates) require 30-day retention of prompts and outputs, effective June 9, 2026, so an organization with zero data retention has to set up retention first. He configures it at the workspace level, and Anthropic handles the retained data under the same controls as the direct API. Amazon Bedrock is a different route to Claude, and there the retained data stays in AWS.